To tidy a product-catalog pipeline, a developer at an online marketplace plans to move description writing into overnight bulk jobs and to upload supplier PDFs once for reuse. Her organization receives a record whenever Anthropic staff view its Messages API content, and she assumes the new pieces inherit that record.

They fall outside it. Access Transparency, the Claude Platform capability that writes `anthropic_access` activities to the Compliance API Activity Feed, does not cover anything that zero data retention (ZDR) does not cover. The Message Batches API, the Files API and Anthropic-hosted stateful applications are all examples of what is excluded. Her bulk jobs on the Message Batches API and her uploads through the Files API would have no Access Transparency coverage. For any other feature in the redesign, the feature eligibility table in Anthropic's data retention guide shows whether it is ZDR eligible.